The Xsolla AI Toolkit, a plugin in the Claude marketplace on claude.com, includes one connector and eight skills. Its connector is named Xsolla Docs and connects to xsolla.mcp.kapa.ai. The skills are catalog-design, headless-checkout-integration, login-setup, login-styling, merchant-setup, production, shop-setup and webhooks-impl. Between them, they cover Xsolla workflows from creating a merchant account to taking a headless shop to live production payments.